Menus at a school cafeteria company change weekly, and a developer wants a Python script that asks Claude, through the company's Google Cloud project, to describe each dish. The Python SDK's `AnthropicVertex` client calls Claude Models on Google Cloud (Google managed), which Google operates within Agent Platform. It ships in the `vertex` extra:

```bash
pip install -U "anthropic[vertex]"
```

```python
from anthropic import AnthropicVertex

project_id = "MY_PROJECT_ID"
region = "global"

client = AnthropicVertex(project_id=project_id, region=region)

message = client.messages.create(
    model="claude-opus-5-6",
    max_tokens=1024,
    messages=[{"role": "user", "content": "Hey Claude!"}],
)
print(message)
```

Setting `region` to `"global"` selects the global endpoint, and the client authenticates with Application Default Credentials. Because the model is Claude Opus 5.6, the project needs data sharing turned on or zero data retention approved for that model; without either, the request returns a 403 error. After the greeting works, the developer swaps in the dish list.